**Link badges in the Claude Code footer row**

To get link badges in the footer row of Claude Code based on regular expression matches, there is a dedicated setting. Either managed settings or user settings can hold it. It became available on June 12, 2026, with the release of Claude Code 2.1.176, under the name `footerLinksRegexes`.